**What "Real world prompting" covers**

"Real world prompting" is one of the educational courses that Anthropic keeps in its GitHub repository anthropics/courses. Its subject is the step from knowing individual prompting techniques to using them together: over five lessons, the learner sees how to incorporate key prompting techniques into complex, real world prompts. Anthropic describes it as a comprehensive real world prompting tutorial.

The course assumes some background. Anthropic designed it for experienced developers who have "already dipped their toes into the world of prompt engineering." The group it has most in mind is developers who have finished another Anthropic course, the "Prompt engineering interactive tutorial", which the repository describes as a comprehensive step-by-step guide to key prompting techniques.

The five lessons appear in this order:

1. Prompting recap
2. Medical prompt walkthrough
3. Prompt engineering process
4. Call summarizing prompt walkthrough
5. Customer support bot prompt walkthrough

Three of the five titles name a walkthrough of a particular prompt: a medical prompt in lesson two, a call summarizing prompt in lesson four and a customer support bot prompt in lesson five. The other two lessons are the opening recap and the third lesson, on the prompt engineering process.